# How to take an MCP extension from prototype to Stable

A Model Context Protocol (MCP) extension advances through stages by way of SEPs, the proposals filed in the main MCP repository and reviewed by the Core Maintainers.

1. **Prototype it as Experimental.** Place it under `specification/experimental/` in an existing `ext-` repository, or create a separate repository with the `experimental-ext-` prefix. Prototyping can happen before or alongside a SEP.
2. **Meet the ground rules.** Associate the extension with a Working Group or Interest Group. An `experimental-ext-` repository has to show its experimental status clearly, for example in the README, and any published package needs a name that shows it too.
3. **Satisfy the requirements for every extension.** Write the specification in RFC 2119 language (MUST, SHOULD, MAY) and list at least one Extension Maintainer in the repository's `MAINTAINERS.md`.
4. **Propose Beta.** Create a SEP of type Extensions Track and state whether the intended destination is Stable or Core.
5. **Build a reference implementation.** At least one, in an official SDK, must exist before the SEP can be reviewed.
6. **Publish after acceptance.** Core Maintainers have final authority over inclusion. Once they accept the SEP, open a PR moving the extension to `specification/beta/` in an `ext-` repository, and a Core Maintainer approves the move.
7. **Gather evidence.** Throughout Beta, keep a public list of known implementations and the feedback they give.
8. **Stabilize or promote.** A second Extensions Track SEP moves the extension to Stable. It requires a conformance scenario and two independent implementations that interoperate, one client-side and one server-side. The other route is a Standards Track SEP, which promotes the extension into the core specification.